**How to plan an enterprise rollout of Claude for M365**

Claude for M365 is Anthropic's set of Claude add-ins for Excel, PowerPoint, Word, and Outlook. An enterprise admin preparing a deployment can work through these four items.

1. **Decide whether to connect through a third-party platform.** The add-ins can be used with third-party platforms. The available routes are Amazon Bedrock, Google Cloud Vertex AI, Microsoft Foundry, and an LLM gateway.

2. **Complete the Microsoft Graph consent if Outlook is in scope.** Claude for Outlook is the add-in that triages a user's inbox, writes reply drafts in that user's voice, produces thread summaries, and looks for meeting times. Before it is deployed, an admin must grant Microsoft Graph consent. This is done one time.

3. **Review the observability features.** Admins have three to consider: audit through OpenTelemetry, usage analytics, and spend tracking. Security architecture diagrams are also provided for the add-ins.

4. **Choose whether to send the audit trail to your own collector.** Claude for M365 lets an admin configure a custom OpenTelemetry collector. With that in place, the audit trail is routed to a collector that the admin's organization operates. Configuration keys and a span reference are documented for this setup.

Of these items, the Microsoft Graph consent has a fixed position in the schedule, because it has to be finished ahead of the Claude for Outlook deployment.